Emeka maintains a connector for his engineering group, and it serves skills along with everything else. Testers say those skills were usable in Claude last sprint and are not now, though he has deployed nothing.

Before debugging his server, he should ask about the Skills over MCP setting, an organization setting that lets members use the skills that connectors serve. The Compliance API logs changes to it. In the response from `GET /v1/compliance/activities`, the `updates` array of a `ClaudeOrganizationSettingsUpdated` activity contains an entry of type `skills_over_mcp_enabled` when the setting was changed:

```json
{
  "type": "skills_over_mcp_enabled",
  "previous_value": true,
  "current_value": false
}
```

Here the setting went from on to off for the organization. The two value fields are optional booleans, and either may be null.